Henrik maintains a research assistant for a university lab. A ticket tells him to "archive" the container of agent memories from last term's project, and a colleague suggests sending the delete call. Henrik wonders whether those are the same thing.

They are two separate operations in the Claude API beta reference, where the container is called a memory store. Each has its own method and path:

```
POST   /anthropic/v1/memory_stores/{memory_store_id}/archive
DELETE /anthropic/v1/memory_stores/{memory_store_id}
```

The first line is Archive a Memory Store, a POST request to the store's path with `/archive` appended. The second is Delete a Memory Store, a DELETE request to the store's own path with no suffix. Because the ticket asks for archiving, Henrik sends the POST that ends in `/archive`.